Marcus is writing the authorization endpoint for a fleet-tracking product with a remote, Verified connector in the Claude directory. He wants to tell apart two kinds of visitors: people who asked to use their Claude account and everyone else. His first idea is to ask each visitor again on a screen of his own.

Claude already passes that choice along. With signing in with Claude, a beta option for connectors, a person adding the connector sees a dialog box that asks **How do you want to sign in?** When the person chooses to sign in with Claude, Claude sends this parameter to the connector's authorization server:

```
idp_hint=claude
```

Marcus can check incoming requests for that parameter. When it is present, he either redirects the person straight to Claude's approval page or shows a page with one Claude button and his product's name.